Edits that an agent makes to a memory store may still be unsaved in its sandbox when you decide that the session is finished. Deleting the session at that point throws those edits away. To give the sandbox time to save them in self-hosted Claude Managed Agents, take one step ahead of the deletion: archive the session.